# Comparison: updating an agent versus overriding `model` for a session

Claude Managed Agents offers two ways to change model settings. An update (`POST /v1/agents/{id}`) changes the stored agent and creates a new version. A per-session override, supplied at session create, affects that one session. The two treat omitted fields differently.

| Left out of the supplied `model` object | Agent update | Session override |
|---|---|---|
| `effort` | Stored level is kept if `id` is unchanged; resets to the new model's default if `id` changes | Session runs at that model's default effort level |
| `inference_geo` | The agent's pin is cleared | The pin is cleared for that session |

The override column follows from one rule: an override swaps out the agent's entire `model` object and merges nothing from it. The agent's effort level is not carried over, so a session that needs a particular level states it in the override. Requesting a level that the model lacks returns a 400 error.

`inference_geo`, the pin on the geography serving model requests, behaves the same way in an override: a supplied value is applied, and an absent one removes the pin. With no pin, every model request uses the workspace's default inference geo as it stands when that request is served.

An override that keeps both settings of a pinned, high-effort agent repeats them:

```json
{"id": "claude-opus-5-6", "effort": "high", "inference_geo": "us"}
```

Session create is the last chance to choose the pin. It stays fixed for the session's lifetime, so a session that started without one cannot gain it midway.